A CI check at an e-commerce company always passes, even on a commit whose plugin collection was deliberately broken. The check calls Claude Enterprise's dry run for plugin marketplace content and fails only on an HTTP error.

That test looks in the wrong place. In the Plugins API (Claude Enterprise only), `validate_repository` and `validate_archive` under `/v1/organizations/plugin_marketplaces/` both return a `plugin_marketplace_validation_report`. Content problems are described inside that report and are not raised as HTTP errors. Even an unreadable repository or archive yields a successful request with `valid: false`. The check should read `valid`, as in this Python SDK version, run with an Enterprise Admin API key:

```python
client = anthropic.Anthropic()

with open("marketplace.zip", "rb") as archive:
    report = client.organization.plugin_marketplaces.validate_archive(archive=archive)

if not report.valid:
    raise SystemExit("marketplace content is invalid")
```